**Q: I assumed type definitions for the Anthropic Ruby gem had to be obtained separately. Our team uses Sorbet and Solargraph. What did the SDK provide?**

Typing manifests began shipping with the gem itself in version 0.1.0-alpha.1 of the Anthropic Ruby SDK (anthropic-sdk-ruby), released on 2025-04-08.

For Sorbet, the Ruby type checker, that release made two changes. It started using tagged enums in its Sorbet type definitions, which was listed as a breaking change. It also began consistently accepting `AnyHash` types in parameter positions.

For Solargraph, the Ruby language server, 0.1.0-alpha.1 added support for generics. Of these four changes, the tagged enums were the one marked as breaking.